Halfway across and halfway down, (0.5, 0.5), names the same spot on an uploaded image, on a full-resolution scan of it, and on a screen showing the same view. That portability is the reason to convert Claude API pixel coordinates into relative coordinates in [0, 1]. On a 1075x1520 original, multiplying by width and height yields (537.5, 760.0), and other targets use their own dimensions. When the target is a HiDPI screen whose screenshot pixels differ from its logical coordinates, divide the result by the display scale factor as well.